**End-state grading for agents that act on an environment**

End-state grading scores what an agent left behind instead of its transcript. It applies to evals of Claude agents that act on an environment, such as coding agents. The task runs in a disposable workspace, and programmatic checks then confirm that:

- tests pass
- the diff applies cleanly
- expected files, rows or values are present
- nothing off-limits was touched
- step and tool-call counts are within budget

A judge that reads a coding transcript is grading the narration, whereas the environment holds the actual answer.